When a few actions of a large API get most of the use, an MCP server can give the top 3–5 their own dedicated tools. The remaining, less common actions stay in the server's internal catalog, where Claude finds them with `search_actions` and runs them with `execute_action`. Anthropic's `build-mcp-server` skill, the entry point of the mcp-server-dev plugin, describes this arrangement alongside its search + execute pattern and calls it the hybrid.